A tool for novelists sends manuscripts to the Claude API for feedback. Its developer wrote a handler that splits the text whenever HTTP 413 comes back, yet a very long manuscript fails without ever triggering it.

The handler is watching the wrong status. A model's context window is the amount of input it can take in, and input that exceeds it is a different error from an oversized request. The Claude API returns 400 `invalid_request_error` with the message `prompt is too long`. The 413 `request_too_large` status covers a request body over the maximum size or image data that is too large.

The developer should add a branch for a 400 whose message contains `prompt is too long` and shorten the input there. Checking the message matters, because malformed JSON and missing parameters also return 400 `invalid_request_error`.